**Delivering mid-conversation instructions to a model that refuses system messages**

Instructions or tool changes that your conversation carries in system messages still have to reach a model like Claude Opus 4.7, which returns a 400 error on `role: "system"`. Put what it needs in the top-level system prompt and tools for that one request, and leave the system messages out. Only select Claude models accept that role, so make this decision where the model gets picked, for example in a router. The saved history keeps its system messages throughout.